**I heard the Coteach plugin for Claude only gives you one diagram at a time, and that you have to write the request in a special format. Is that right?**

Both parts are mistaken. With Coteach, the K-12 math diagram plugin in the Claude marketplace, you describe the visual you need in plain language, so ordinary sentences serve as the request. Coteach then generates up to four separate math diagrams. Four is the upper limit, and the marketplace listing words it as "up to four separate math diagrams", which does not promise four every time. A teacher preparing a fractions lesson, for example, could describe the fraction models wanted in everyday words and let Coteach generate them directly in Claude.